**`usage.completion_tokens` in tau2-bench messages**

`messages[*].usage.completion_tokens` is the path, inside each simulation of a tau2-bench `results.json`, that the eval-audit-and-sweep skill uses for output-token totals. The skill, from Anthropic's "Picking the Right Model" workshop, counts only messages whose `role == "assistant"` and adds up their values. Its sanity-check one-liner does this for a simulation `s` with the following expression:

```python
out=sum((m.get('usage') or {}).get('completion_tokens',0) for m in s['messages'] if m.get('role')=='assistant')
```